At harvest time, a farm-supply cooperative's crop-treatment helper declines more questions than usual, even though refused requests are supposed to move to another model. Inspecting `stop_details` and `usage.iterations` on a failed response, the developer sees a model name in `recommended_model`.

The helper uses server-side fallback, a beta enabled by the header `server-side-fallback-2026-07-01` on the Claude API and on Claude Models on Google Cloud (Anthropic managed). On a response that is still a refusal, a named `recommended_model` has a specific meaning: that model was either rate limited or overloaded.

Two fixes are open to the cooperative. Its code can read the name and send the same request straight to that model. The team can also raise the rate limits for that model, which suits a seasonal peak like this one.